A crossword publisher experiments daily with the prompt of its clue-checking agent. The developer worries that a half-finished edit will leak into the live puzzle editor, whose lead agent lists that checker as a helper.

It won't. Claude Managed Agents (beta) snapshots an agent's configuration whenever the agent is created or updated. Agents named in a `predefined_agents` list, under `subagents` or under `workflows`, stay pinned to the versions resolved at that moment. Later changes to the clue checker's definition aren't picked up.

Routine edits to the lead are safe too: an update that doesn't send the list keeps the existing pins. An update that does send it needs more care. An entry with no `version`, such as `{"type": "agent", "id": agent.id}`, is then pinned to the agent's latest version at that time.

These lists belong to the `multiagent_20261001` type, which is not available on Amazon Bedrock.